After inheriting an old project, a site reliability engineer at a publishing house has two questions about the credential store its agents relied on. Has it been shelved, and what dates does it carry?

The `anthropic_beta_vault` data source answers both. It belongs to the Anthropic Terraform provider, a public beta, and retrieves a vault, which stores credentials for agents to use during sessions. The read-only `archived_at` attribute, a String, tells when the vault was archived and is null if it is not archived, so comparing it with null shows the vault's state. The read-only `created_at` and `updated_at` attributes are Strings holding timestamps in RFC 3339 format.

```hcl
variable "vault_id" {
  type = string
}

data "anthropic_beta_vault" "legacy" {
  vault_id = var.vault_id
}

output "is_archived" {
  value = data.anthropic_beta_vault.legacy.archived_at != null
}

output "updated_at" {
  value = data.anthropic_beta_vault.legacy.updated_at
}
```